**Reference: three ways to refine a Claude Design design**

A design in Claude Design consists of artboards, one per screen, on a canvas beside the conversation. It can be changed by hand, through a comment left for Claude, or by a request in the conversation. Whichever method is used, changes save as they happen; no Save button exists.

**Editing by hand**

| Goal | Action |
|---|---|
| Select an element | Click it |
| Retype text | Double-click the text |
| Move an element | Drag it |
| Add text, notes, shapes or a new artboard | Use the toolbar |
| See the selected element's settings | Look at Properties |

**Commenting for Claude**

A comment suits a change to a single element. The sequence has four parts:

1. Turn on comments.
2. Click the element.
3. Write what should change.
4. Keep "Send to Claude" checked.

Claude then carries out the change and posts its reply in the comment thread.

**Asking in the conversation**

Larger changes, such as a new state or another alternative, belong in the conversation. A request might ask how a page handles its empty, error and loading states, each on its own artboard next to the current one.

**Real components**

When a prototype is built from a product's real components, such as the buttons and forms already in use, those components show up on the artboard exactly as they are in the code. The way to change one of them is to ask Claude.